Three days for one job and under three months for another are the timelines a July 2026 claude.com article gave for two large refactors at Datadog. The three-day job was refactoring a custom protobuf parser, and the longer one was moving a metrics control off FoundationDB by rewriting it for Postgres. Datadog's engineers did both with Claude Code.